**Q: Style question: should an Agent Skill's description begin "This skill does..." like a product blurb?**

Write it as an instruction to the agent instead. In Agent Skills, the `description` in the `SKILL.md` frontmatter should use imperative phrasing, so "Use this skill when..." is the better opening and "This skill does..." is the one to avoid.

The reason comes from who reads the field and why. The agent looks at the description while it is deciding whether to act, and an imperative sentence tells it when to act. For a CSV analysis skill, that could mean starting with "Use this skill when the user wants to analyze a CSV file or make a chart from a data file."